**Is there a clever algorithm behind hill-climbing?**

*The name sounds like an optimization technique from a textbook. Do I need to study something before using it on my Claude app?*

The mechanics are simple. Eval hill-climbing (`/claude-api hillclimb`) runs a fixed eval on a Claude-powered app, reads the failures, changes the codebase and runs again. Whether it works depends on discipline, which has four parts:

- Know which change produced which effect.
- Keep a clean record of everything that was tried.
- Read the actual transcripts instead of pattern-matching on summary statistics.
- Avoid tuning on the same cases you score on.

Those habits, more than any theory, are what to prepare.